**Claude Platform on AWS compared with the Claude API for compaction**

Claude Platform on AWS has on-demand compaction, the application-requested conversation summary, in beta through the Messages API (beta `compact-2026-09-04`). Its model list matches the Claude API's with the Claude Mythos models removed. That leaves:

- Claude Fable 5, 5.1 and 5.2
- Claude Opus 4.6, 4.7, 4.8, 5, 5.5 and 5.6
- Claude Sonnet 4.6, 5, 5.5 and 5.6
- Claude Haiku 5.5